**Two nulls in this user profile's enforcement entry. Is the data incomplete, or already expired?**

```json
{
  "type": "restriction",
  "id": "enac_011CZkZEq4TnWb7xLfRgPm2v",
  "reason": "fraud_or_abuse",
  "action": null,
  "opened_at": "2026-10-02T19:30:00Z",
  "expires_at": null
}
```

Neither. This is a complete entry from `enforcement_actions` on a Claude Platform user profile, and being in that list means it's open. `expires_at` holds the time when the action ends by itself, so `null` says this restriction has no end date. `action` describes what the end customer can do to clear it, and its value is always `null`. As for the rest, `opened_at` records when Anthropic opened the action, `reason` says why, and `id` is the action's own ID, which starts with `enac_`.